**Can the AI practice launch before the policy is updated?**

Whether a new AI practice can go ahead before the AI policy is revised turns on how serious the gap is. If the gap is only ADVISABLE, meaning the policy is silent without being contradicted, the practice can proceed and the wording is fixed at the next policy refresh. A REQUIRED gap is different: the update should come before go-live, and immediately when the practice is already running. These two recommendations make up the timing advice in direct query mode of `policy-monitor`, the skill in anthropics/claude-for-legal's `ai-governance-legal` plugin.